Deleting the Claude Code agent assigned to an entire Slack workspace can remove, in the same request, the agents assigned to individual channels of that workspace. The Claude API's compliance feed names the workspace's agent in `agent_id` and up to 100 of the channel agents in `cascaded_agent_ids`. If more than 100 went with it, the boolean `cascaded_agent_ids_truncated` is true. These fields belong to the `ccr_agent_deleted` activity, which this request returns:

```
GET /v1/compliance/activities?activity_types[]=ccr_agent_deleted
```